**Q: I'm on a Mac. I copy a screenshot, press Cmd+V in Claude Code, and no image gets attached. I guess the terminal version just doesn't take images?**

Claude Code does accept images in the terminal; the shortcut is what's tripping you up. On a Mac, the two key combinations do separate jobs. Cmd+V pastes text, while Ctrl+V is the one that pastes an image from your clipboard. Copy the screenshot again and press Ctrl+V, with the Control key rather than Command.

Dragging the image into the terminal is another way to add it to your prompt. Either method works for things like error dialogs, UI mockups, and whiteboard photos.